`maxRetries` can be set at two levels in the Anthropic TypeScript SDK. Passed to the `Anthropic` constructor, it becomes the default for all requests; passed in the second argument of a method call, it applies to that request. Its default is 2, and a value of 0 disables retries.

```typescript
const client = new Anthropic({
  maxRetries: 0 // default is 2
});

await client.messages.create(
  {
    max_tokens: 1024,
    messages: [{ role: "user", content: "Hello, Claude" }],
    model: "claude-opus-5-6"
  },
  { maxRetries: 5 }
);
```